**Q: Am I right that NDWA's aim with Ask Aya goes past giving workers information and negotiating tips?**

You are. Anthropic asked Ai-jen Poo, Co-founder and President of the National Domestic Workers Alliance (NDWA), about the bigger goal beyond helping workers negotiate. Poo answered: "Anybody can get information. It's about what that information leads you to, and what we're trying to lead people to is each other." The remark came in a conversation about Ask Aya, the AI support tool NDWA built on Claude for nannies, house cleaners, and home care workers, who often work in isolation inside private homes.